A weekly step back from the bench or keyboard begins with clearing one's head through a walk, a coffee or a change of scene. The researcher then reviews the week's events, asks what was learned, asks what should happen next, updates the project's decision tree and plans the coming week's execution work (Level 1). These six steps of strategic evaluation form the Level 2 Weekly Protocol in Decision Tree Navigation, a skill within Anthropic's bio-research plugin.